Birthday-card verses are four lines long, and the developer of a greeting-card shop sees no reason for Claude to deliberate over them. She switches reasoning off in her C# request to Claude Sonnet 5.6 and gets a 400. Lowering the effort level changes nothing, and a small token allowance for reasoning fails the same way.

Thinking is always on for Claude Opus 5.6, Claude Sonnet 5.6 and Claude Opus 5.5. On these models `ThinkingConfigDisabled` returns a 400 at every effort level, and a thinking budget does as well.

The Anthropic C# SDK leaves her two equivalent choices: omit `Thinking` from `MessageCreateParams`, or send `ThinkingConfigAdaptive`. Omission looks like this, here with Claude Opus 5.6:

```csharp
var parameters = new MessageCreateParams
{
    Model = "claude-opus-5-6",
    MaxTokens = 1024,
    Messages = [new UserMessageParam { Content = "Write a birthday verse." }],
};
```

Depth is adjusted through `OutputConfig.Effort`.